**Idle sandboxes hang around for half an hour in self-hosted Claude Managed Agents on Kubernetes, right? One of our agents starts a dev server and comes back to it later.**

That was the default in 0.15.0 and earlier. In releases after 0.15.0, an idle sandbox on Kubernetes ends after about 5 minutes, and the processes inside it end too. A dev server that your agent left running would be gone by the time the agent returns 20 minutes later.

To get the old behavior back, set `sandbox.idleTimeout` to `30m`. The setting belongs in the sandbox values file (such as `cma-values.yaml`), and if you have several of those files, every one of them needs it.